Users of a product built on Claude Opus 5 may see the model remark on errors in its earlier statements more often than previous models did. If that is unwanted, give Claude Opus 5 a test for when to speak up: would the error alter the user's code, conclusions or decisions? When it would, the correction should be plain and short, followed by a return to the task. When it would not, the model should repair the slip silently. An instruction along these lines limits correction narration.